**Do I have to write `autoMode.environment` entries by hand in Claude Code? And does the helper command work with an API key?**

`/auto-mode-setup` can draft them for you. It builds `autoMode.environment` entries from your project and recent sessions, then you review the draft and save it to your user settings.

It works with a Claude Console API key, but the minimum Claude Code version depends on how you sign in and on your platform:

- Pro, Max, Ultra, or Team plan: v2.1.228 or later
- Those same plans on native Windows: v2.1.233 or later
- Enterprise plan or a Claude Console API key: v2.1.283 or later